`tools: $tools` is how tool definitions enter a streaming Claude API request in the Anthropic PHP SDK. It is a named argument of `createStream`, placed alongside `model`, `maxTokens` and `messages`, and named arguments need SDK v0.5.0 or later. Here `$tools` holds the application's tool definitions.

```php
$stream = $client->messages->createStream(
    model: 'claude-opus-5-6',
    maxTokens: 64000,
    tools: $tools,
    messages: [['role' => 'user', 'content' => 'Check the stock level of item A-100']],
);
```